**`Access-Control-Allow-Origin` and the `OPTIONS` preflight on a connector**

`Access-Control-Allow-Origin` must be present on every response from a remote MCP server used as a connector in the Claude for M365 add-ins on Bedrock, Vertex AI, Foundry, or an LLM gateway. The value can be `*` or the add-in's origin:

```
Access-Control-Allow-Origin: https://pivot.claude.ai
```

Error responses need it too, since without it the add-in can't distinguish a `401` from a network failure. The server must also answer the browser's `OPTIONS` preflight with a 2xx status, without asking for credentials.